**`Get`, `Update` and `Delete` on `client.Organization.TelemetryDestinations`**

`Get`, `Update` and `Delete` on `client.Organization.TelemetryDestinations` in Anthropic's Go SDK each act on one telemetry destination at /v1/organizations/telemetry_destinations/{destination_id}. `Get` sends GET and returns `*anthropic.TelemetryDestination`. `Update` sends POST with an `anthropic.OrganizationTelemetryDestinationUpdateParams` body and returns the same type. `Delete` sends DELETE and returns `*anthropic.DeletedTelemetryDestination`. Only `Update` accepts a params struct; `Get` and `Delete` take just the context and the destination ID.

```go
// body: anthropic.OrganizationTelemetryDestinationUpdateParams
dest, err := client.Organization.TelemetryDestinations.Get(ctx, destinationID)
dest, err = client.Organization.TelemetryDestinations.Update(ctx, destinationID, body)
deleted, err := client.Organization.TelemetryDestinations.Delete(ctx, destinationID)
```